A wine-shop app has a mixed wish list: a one-off tasting note for each bottle, a sommelier chat that appears as it is written, stock lookups during that chat, label data in a fixed shape, and an offline pass over the whole catalog. The lead developer also wants to write the loop that drives multi-step work herself.

All of it fits the Messages API, Anthropic's primary surface. The tasting note is a single request and the sommelier is streaming chat. Stock lookups are tool use, fixed-shape label data is structured outputs, and the catalog pass is batch processing. Prompt caching is on this surface too. Her own loop is a custom agent loop, which the Messages API also suits.

In Claude Code, the bundled `claude-api` skill gives Claude current Messages API reference material for each of these tasks.